The session's effort level stopped carrying over to certain helpers in Claude Code 2.1.317, released on November 3, 2026. The change applied to a subagent or teammate whose model differs from the one in the main conversation. Such a subagent or teammate takes the effort level saved for the model it runs on, or else that model's default.